Claude Opus 5, Claude Opus 4.8, Claude Opus 4.7, and Claude Sonnet 5 have five Messages API steps in common when migrating to Claude Opus 5.6. Remove the `disabled` thinking type, replace forced tool use with `auto`, move computer use to the toolset and update the agent loop, set the effort level explicitly, and limit each batch request to 128,000 output tokens. Claude Opus 5 code additionally checks requests that ask for fast mode. Advisor tool users on the other three models choose a supported advisor and expect encrypted advice.